A platform engineer at a ticketing company is writing a thin HTTP wrapper so that other teams can look up an agent's configuration. He has to decide which request headers the wrapper exposes, and with what types.

The wrapper calls Get Agent (`GET /v1/agents/{agent_id}`), the Claude API's beta endpoint for retrieving a Managed Agents agent. The endpoint lists three headers, each marked optional:

- `anthropic-version`, a string
- `anthropic-beta`, an array of `AnthropicBeta` values
- `anthropic-workspace-id`, a string

He therefore models `anthropic-beta` as a list and the other two as single strings. Although all three are optional in the listing, the example calls do send `anthropic-version: 2026-10-21` and `anthropic-beta: managed-agents-2026-04-01`, and the Claude Platform on AWS example also sends `anthropic-workspace-id`. He uses the first two values as the wrapper's defaults.